**Cleaning up after reading flagged messages from your computer**

CLI sign-in for flagged message reads on Claude Platform leaves a profile active whose token can only read the messages in Safety Cases (Safety Cases API, beta, part of the Compliance API). Once the reading is done, sign out, choosing the command by what else is on the machine. Someone who has a previous CLI profile runs `ant auth logout --profile flagged-messages` and returns to that earlier profile. Someone with no other profile runs `ant auth logout --all` instead.